**Getting a clean release when a runner's host is destroyed on schedule**

Spot-instance reclamation or a sandbox lifetime cap can destroy a host at a known time without a signal, or with too little grace to drain. In Claude Code self-hosted environments (Team and Enterprise public beta), Anthropic's control plane can't tell a signal-less kill from a crash, so it logs a lost worker in place of a clean release and requeues the session to another runner. The remedy is a retire time a few minutes ahead of the kill:

```
--retire-at <epoch-seconds>
```

Any turn still running when the host dies is lost even with the flag.